"Comment GUIDE and I'll send you…" is an example of a prompt that asks an audience to respond with a keyword, here GUIDE. Campaigns of this kind fire when a person comments, DMs (sends a direct message) or messages the keyword. Setting up these comment-to-DM and keyword DM campaigns with Chatamatic on Instagram, Facebook, WhatsApp, Threads and LinkedIn is the stated purpose of comment-to-dm, a component of the Chatamatic plugin listed on the Claude marketplace, whose description supplies that example.